Jonas is moving a support agent off the OpenAI Agents SDK. He liked that `@input_guardrail` was registered with the framework, and he wants something similar that stops a bad message before the model reads it.

The closest structural match in the Python Claude Agent SDK is the `UserPromptSubmit` hook. A hook is a callback registered on `ClaudeAgentOptions`, and this one fires before the prompt reaches Claude and is able to block it by returning `{"decision": "block", "reason": "..."}`.

There is a catch he should plan for. As of March 9, 2026, a block by this hook left `ResultMessage.result`, the field holding the final answer, as an empty string, and the reason was not surfaced to the caller. If his users must read why they were refused, a plain function called before the client starts serves better, since it controls its own return text.